Base pricing for Claude Mythos 5, a model restricted to organizations verified through Anthropic's verification programs, has two rates. Input tokens cost $10 per million and output tokens cost $50 per million. The Batch API discounts both by 50%, so a batch request pays $5 per million input tokens and $25 per million output tokens. The abbreviation MTok in these prices stands for one million tokens.